**Two Python clients for one EFS integration**

A platform that offers Enterprise Frontier Safeguards (EFS) to its end customers on Claude Models on Google Cloud (Google managed) uses two clients from the Python SDK. EFS is in beta, known as Preview on Google Cloud.

`anthropic.Anthropic()` handles user profiles, one per end customer. Ahead of the first onboarding, unset `ANTHROPIC_AUTH_TOKEN`, leave the `ant` CLI admin profile used during setup, and sign in to the default workspace with the CLI (another credential for onboarding calls also works). The function below suits a new end customer on the platform's product and bucket. It creates the profile and marks it as eligible in one call, given the eligibility list's `elst_` ID and the default workspace's ID, and it returns a `uprof_` ID.

```python
import anthropic
from anthropic import AnthropicVertex

client = anthropic.Anthropic()
vertex = AnthropicVertex(project_id="my-project", region="us")

def onboard(name, list_id, workspace_id):
    profile = client.beta.user_profiles.create(
        name=name,
        policy_attestations={
            "efs_edc_20261119": {"type": "list", "eligibility_list_id": list_id},
        },
        workspace_id=workspace_id,
        betas=["platform-efs-attestation-2026-11-05"],
    )
    return profile.id

def show_programs(profile_id):
    print(client.user_profiles.retrieve(profile_id).programs)

def send(profile_id, text):
    return vertex.messages.create(
        model="claude-fable-5-2",
        max_tokens=256,
        messages=[{"role": "user", "content": text}],
        user_profile_id=profile_id,
    )
```

`AnthropicVertex` sends the model requests. It needs the SDK's Google Cloud support installed, the platform's project ID, and an endpoint in a region where a bucket was saved, here `us`.

Between `onboard` and `send` sits the status check. Call `send` only once `programs.efs.status` reads `active` (C# and Go write it `Programs.Efs.Status`). Check again later on `pending`. A `rejected` profile means the end customer can't use EFS.